A 3D-printing service generates JSON Schemas automatically from its job classes. The developer wants Claude's print-job calls held to those schemas and plans to paste the generated output in unchanged.

Strict tool use on the Claude API is the feature that fits: `"strict": true` on a tool definition makes the tool's inputs follow its `input_schema`. No new schema language is involved, because `input_schema` uses standard JSON Schema format. There are some limitations, however, and only a subset of JSON Schema is supported, so generated output should be compared with Anthropic's list of JSON Schema limitations first.

A working strict schema can have this form:

```json
{
  "type": "object",
  "properties": {
    "material": {"type": "string", "enum": ["pla", "resin"]}
  },
  "required": ["material"],
  "additionalProperties": false
}
```

With a supported model such as `claude-opus-5-6`, the `input` follows the schema when the stop reason is `tool_use`.